**I mostly work in the terminal. Can I test MCP Events with the Inspector there, or is that a browser-only thing?**

The terminal works too. The Inspector's TUI has an Events pane, and the CLI and mcpdo offer the `events/*` methods. The web client shows an **Events** tab, where you can list event types and subscribe by poll, push or webhook.

Two conditions apply. The Events extension (`io.modelcontextprotocol/events`, SEP-3415) exists only on the modern protocol era, MCP revision 2026-07-28, and the server must advertise it. Since the Inspector defaults to `legacy`, change the server's `protocolEra` field in its catalog or config file, or pass `--protocol-era modern` to the CLI or TUI for a single run.